A compliance review of Claude API trace export has several points to record. Delivered data sits with the chosen observability service, outside Anthropic, where that service's retention and access controls apply. Spans from the SDK move from the developer's environment straight to the developer's exporter. An organization under HIPAA can export metadata. Each span inherits its eligibility from whichever feature produced it, and Covered Models carry restrictions. The eligibility in question is zero data retention (ZDR), for which Claude's OpenTelemetry export is eligible.